**Q: Which resumption error codes should my error handler for the Claude beta Messages API recognize?**

Five. The beta Messages API defines one resumption error details object per code, and each object has an `error_code` field with a fixed value:

- `BetaResumptionRequestChangedErrorDetails`: `"resumption_request_changed"`
- `BetaResumptionTokenCheckUnavailableErrorDetails`: `"resumption_token_check_unavailable"`
- `BetaResumptionTokenInvalidErrorDetails`: `"resumption_token_invalid"`
- `BetaResumptionTokenRequiredErrorDetails`: `"resumption_token_required"`
- `BetaResumptionTokenUnusableErrorDetails`: `"resumption_token_unusable"`

Four of the five codes begin with `resumption_token_`, and `resumption_request_changed` is the exception. A handler that matches only on the `resumption_token_` prefix would therefore miss that one code, so compare against the full strings when you want all five cases covered.